# Choosing among the reference session stores in the Claude Agent SDK for TypeScript

A `SessionStore` is the object that the Claude Agent SDK for TypeScript writes session transcripts to and reads them back from. Three reference adapters sit under `examples/session-stores/` in the SDK's repository: `S3SessionStore` in `s3/src/S3SessionStore.ts`, `RedisSessionStore` in `redis/src/RedisSessionStore.ts`, and `PostgresSessionStore` in `postgres/src/PostgresSessionStore.ts`. None of them is published to npm or maintained as production code, so you copy the one you want into your project. Whichever you pick, `query()` receives it as `options: { sessionStore: store }`, which leaves the choice to how each backend carries out `append()` (writing entries) and `load()` (reading them back).

**Pick S3 if object storage suits you.** Transcripts become JSONL part files with this address:

```
s3://{bucket}/{prefix}{projectKey}/{sessionId}/part-{epochMs13}-{rand6}.jsonl
```

Every `append()` adds a new part, and `load()` lists the parts, sorts them and concatenates them. Past 1000 part files, `load()` still paginates correctly, but its latency grows linearly, so periodic compaction is worth considering.

**Pick Redis if you want list operations.** An `append()` is an `RPUSH` combined with an index update inside one `MULTI`, and a `load()` is `LRANGE 0 -1`. Eviction silently drops session data, so set `maxmemory-policy noeviction` or use a dedicated DB.

**Pick Postgres if you want rows.** An `append()` is one multi-row `INSERT`, and a `load()` runs `SELECT entry ... ORDER BY id`. The table grows without bound, so it needs a retention job.

| Adapter | `append()` | `load()` |
| --- | --- | --- |
| `S3SessionStore` | new part file | list, sort, concatenate |
| `RedisSessionStore` | `RPUSH` + index update in one `MULTI` | `LRANGE 0 -1` |
| `PostgresSessionStore` | single multi-row `INSERT` | `SELECT entry ... ORDER BY id` |